ICE Data Services is a plugin listed in the Claude marketplace. Its listing describes the plugin's job as analyzing U.S. fixed income trade and reference data. The trade side covers bond trades reported to FINRA TRACE and MSRB RTRS, and the reference side covers descriptive facts about bonds, such as coupon details and maturity dates. The listing page offers an "Add to Claude" link.